A primary school governor in her first term is asked by a parent whether any classroom AI tool lets adults see what the children are typing. She wants a real example to bring to the next meeting. RileyBot is one. It is an AI learning assistant for K-12 students, meaning kindergarten through the last year of secondary school, and it runs on Claude through the Claude Platform. Anthropic's customer case study describes two jobs for it: helping students learn more effectively, and giving teachers and parents complete transparency into children's AI interactions. The second job is the one the parent asked about. For the governor's notes, Anthropic's listing files RileyBot under education, gives its company size as small, and places it in Europe.